Before writing a parser for her company's Claude token figures, a data engineer needs to know the outer shape of the JSON she will receive. Her pipeline reads `GET /v1/organizations/analytics/usage_report`, the Claude API's legacy usage report, which needs a Claude Enterprise plan and an API key with the `read:analytics` scope.

A successful (200) response is a JSON object with five top-level fields:

- `data`: the array of time buckets, oldest first.
- `data_refreshed_at`: the timestamp of the newest data refresh the request reads, or null when no export yet covers the range.
- `has_more`: whether another page is available.
- `next_page`: the cursor for that page, or null.
- `organization_id`: the ID of the organization.

Buckets beyond `data_refreshed_at` are incomplete. A new integration should target `GET /v1/organizations/analytics/usage` instead.